Planning, acting and collaborating are the three abilities Anthropic names when it pitches its model to teams that want to build AI agents. The company says agents built on its model do all three more effectively, and it adds two further selling points, which it calls superior reasoning and human-quality responses. The model in question is Claude, with no specific version given, and the pitch appears on Anthropic's AI agents solutions page.